A project manager for an infusion trial has leftover items that fit nowhere else in the protocol: how samples are handled, what facilities sites need, and whom to call at night. The clinical-trial-protocol skill in Anthropic's life-sciences repository puts these in Section 10.13 Additional Considerations. It holds study-specific operational details not covered elsewhere, such as biospecimen handling, imaging core lab procedures, special laboratory procedures or centralized assessments. It also records special equipment or facility requirements; the skill's example is "Sites must have capability for 24-hour monitoring for first infusion." If applicable, the section adds emergency procedures: 24/7 contact information for the study team, emergency unblinding procedures, and management of medical emergencies related to the intervention. His sample handling, facility needs and night-time contact all belong there.